**Raw Zoom Video SDK versus the UI Toolkit**

The raw Zoom Video SDK is the option that the Zoom plugin for Claude points to when the pre-built Zoom Video SDK UI Toolkit is the wrong fit. Its pre-built video UI guide lists four such cases: a project needs complete custom UI control, it builds non-standard video experiences, it needs access to raw video/audio data for processing, or it wants a custom rendering pipeline. In any of these, the guide says not to use the toolkit's ready-made components.